The register in a Xero close, as Anthropic's month-end-prep skill (Small Business plugin) defines it, is three things pulled separately, because Xero offers no single read of a month's transactions. Bills come from `get_bills` with `include_line_items=true` and hold supplier invoices, both paid and unpaid. Invoices come from `get_invoices` with `include_line_items=true` and hold customer invoices, paid and unpaid. The bank queue comes from `get_bank_account_transactions` and holds bank-feed lines, whether reconciled or not.